**Building a "continue" button on Claude Haiku 5.5**

*When a long answer breaks off, our app resends the partial text as the last assistant message so the model picks up mid-thought. What's the equivalent now?*

Move the continuation into the user message. Claude Haiku 5.5 rejects assistant prefill, a final assistant turn in `messages`, with a 400 error, so the request has to end with a user turn. Wording like this does the job:

```text
Your previous response was interrupted and ended with `[previous_response]`. Continue from where you left off.
```

Substitute the interrupted text for `[previous_response]`. If your app also used that trailing assistant turn to slip in context reminders on Claude Haiku 4.5, those belong in the user turn too.